A two-person team runs an asynchronous chat bot for a bike-rental shop. They are moving the `anthropic` Python SDK from 0.x to 1.x and wonder which lines of `requirements.txt` have to change.

Two kinds of pin are affected. The first is every `anthropic` entry in manifests and lockfiles. They rewrite it in the file's existing style, for example `anthropic>=1,<2` for a range, and regenerate the lockfile with the project's own tool. Extras such as `anthropic[aiohttp]` are unchanged.

The second is any `httpx-aiohttp` entry, which can also be spelled `httpx_aiohttp`. If that package is pinned only so that `DefaultAioHttpClient()` works, they remove it, because in 1.x the aiohttp transport ships inside the SDK.

```bash
rg -n -F -e anthropic -e httpx-aiohttp -e httpx_aiohttp requirements.txt
```

The hits are the list of pins to edit.